Letting Claude read a live URL on Google Cloud can be done in either of two ways, and neither narrows the choice of model. One is adding the `web_fetch` tool to a Messages API request. The other is using Managed Agents, whose agent toolset includes web fetch by default but omits `max_uses`, `citations` and `cache_control`. Both APIs have the status Available for all models. This availability is stated for the offering called Claude Models on Google Cloud (Anthropic managed).